**Why Claude has no console or upload action until you ask for one**

A developer who adds Claude's browser use tool to a Messages API request may notice that clicking, typing and page reading are all available, while console logs, network logs, file uploads and script execution are not. Those four capabilities (`read_console`, `read_network`, `file_upload` and `javascript_exec`) are withheld by default, and the remaining members are offered by default. The setting behind the difference is the `enabled` field, written under a member's name in the `configs` object of `browser_toolset_20260801`: `false` by default for those four, `true` for the others.